**The line vanishes without an error**

Help desk technician Bram gets tickets from a hotel group's sales staff: the budget note above the message box in Claude Desktop on third-party (3P) sometimes disappears, then returns later. Nobody has seen an error message.

The note is the status line, printed by the program set in `sessionStatusLine` (version 4.4212.0 or later). The line disappears, and the user sees no error, in three cases: the program exits with a code other than 0, it prints nothing, or it takes longer than 10 seconds. The next successful run brings the line back, for example after Claude finishes a turn or the app regains focus.

Bram searches `main.log` on an affected device for `sessionStatusLine`. An entry with `ended with exit code` or `was stopped after 10 seconds` points to the cause, while empty output isn't logged.